**User events** is a tab on an OAuth app in the Claude Console that covers the last 28 days of sign-ins in the Sign in with Claude beta. When a sign-in has a sign-in connection (a lasting link between the app and the user's Claude account), its entry shows the **Connection ID**. With the `openid` scope, the **Identity** field holds the `sub` value taken from the user's ID token claims. Opening the app to see its connections takes the Admin role.